**Q: `AnthropicBedrock` client in Python, model `us.anthropic.claude-opus-4-6-v1`. Which AWS URL covers pricing?**

Use the Amazon Bedrock pricing page: https://aws.amazon.com/bedrock/pricing/. Your client, from Anthropic's Python SDK, reaches Claude Opus 4.6 through Amazon Bedrock's `bedrock-runtime` endpoint, and that page is AWS's pricing reference for developers who call Claude this way. AWS also publishes a Bedrock pricing guide in its user guide, and Anthropic's documentation has its own details under "Cloud platform pricing."

One caution about your setup: models numbered 4.6 or lower don't support API version `2026-10-21` on Bedrock, and requests that send it can return a 400 error. The latest SDK version sends it by default, so pin your current SDK version or install with `pip install -U "anthropic[bedrock]<2"`.